A monitoring specialist at a retailer has upgraded her collector so that it now listens on the standard path. She wants to drop the custom traces address, and she worries that the authentication headers will be lost along with it.

The custom address is `traces.endpoint_url` on the `anthropic_telemetry_destination` resource of the Anthropic Terraform provider. On update, `null` removes it. The API then posts traces to the destination's `endpoint_url` with `/v1/traces` appended:

```terraform
resource "anthropic_telemetry_destination" "example_telemetry_destination" {
  endpoint_url = "https://gateway.example.com"
  workspaces   = { all = {} }
  traces       = { endpoint_url = null }
}
```

Her headers are safe, because a change of `traces.endpoint_url` alone keeps the registered headers. If she later creates a new destination, `null` on create is the same as leaving the setting out.